`ANTHROPIC_BASE_URL` is an environment variable that overrides the API host used by the Anthropic CLI (`ant`). The `--base-url` flag is the command-line way to override the host. One exception applies from `ant` 2.17.0: a request made with `--profile <name>` ignores the `ANTHROPIC_BASE_URL` variable.